Before his team installs a new add-on, Tomás, an IT administrator at a logistics firm, fills in a short inventory entry: what comes in the package, and which outside address it talks to. A developer has asked to add the Claude marketplace plugin for managing their Xata projects and Postgres branches, so Tomás needs those two answers.

He finds both under "What’s included" on the Xata plugin's marketplace listing. The plugin contains a single item, a connector named Xata, and that connector connects to `api.xata.tech`. Tomás writes down one component of type Connector and one host, `api.xata.tech`. For the purpose field he uses the listing's own description, which says the plugin is for managing Xata projects, Postgres branches, schemas, data, and platform resources through the Xata MCP server.